A Claude plugin's components are the separate parts that it bundles: skills, MCP connectors, commands, agents, and in some plugins hooks or a mod. These parts don't necessarily work in every Claude product. Anthropic documents support component by component for chat, Cowork, the Claude desktop app, and Claude Code. Chat, for example, skips agents and hooks, except in a conversation with the unified Claude experience, which combines chat and Cowork. Before relying on a plugin, look up whether the components you need are supported on the platform where you plan to work.